**One-step add and install without leaving the session**

Suppose a coworker published a plugin called `deploy-helper` in a marketplace, meaning a plugin catalog, in the GitHub repository `your-org/plugins`, and you are already working in a Claude Code session. From v2.1.275 onward you can register that catalog and install the plugin together at the session prompt. Check that the source has no spaces in it, because a session doesn't allow them there. The command is `/plugin install` with the `--marketplace` option:

```text
/plugin install deploy-helper --marketplace your-org/plugins
```